A developer who wants citations for an uploaded report, and a name attached to it, configures both on the content block that points to the Claude Files API file. In a TypeScript `client.messages.create` call, the `document` block takes the name in `title` and switches citations on with `citations: { enabled: true }`. Here `uploaded` comes from `client.files.upload`.

```typescript
const response = await client.messages.create({
  model: "claude-opus-5-6",
  max_tokens: 16000,
  messages: [
    {
      role: "user",
      content: [
        { type: "text", text: "What were the main results?" },
        {
          type: "document",
          source: { type: "file", file_id: uploaded.id },
          title: "Q4 Report",
          citations: { enabled: true },
        },
      ],
    },
  ],
});
```